**Keeping a rejected code out of the address bar**

A one-time authorization code travels in the URL when Sign in with Claude (beta) returns a user to your app. If your back end rejects that request and renders a response in place, the code stays visible in the address bar, so redirect to an error page instead. Rejection is required whenever `state` or `iss` is missing or fails to match. Test `state` first and `iss` second, and only then look for an `error` parameter. These three tests form the callback check, and no callback is exempt from them.